A travel booking assistant has grown to several hundred tools covering flights, hotels, rail passes and refunds. Its developer notices that the definitions fill much of the context window before Claude has read the traveler's first message.

The Claude API's tool search tool fits this case: Claude searches the catalog and loads only the tools it needs. It comes in two variants, regex and BM25, both available on Claude 4.5 and later models. Either one is switched on by adding an entry with a `type` and a `name` to the `tools` array.

The regex variant:

```json
{"type": "tool_search_tool_regex_20251119", "name": "tool_search_tool_regex"}
```

The BM25 variant:

```json
{"type": "tool_search_tool_bm25_20251119", "name": "tool_search_tool_bm25"}
```

The dated string goes in `type`, and the undated one in `name`. The developer then adds `"defer_loading": true` to the booking tools that should stay out of context until a search finds them.